**Walkthrough: the agent built in "Claude in Microsoft Foundry: Tool Integrations in Practice"**

The on-demand webinar "Claude in Microsoft Foundry: Tool Integrations in Practice" includes the build of one agent that runs on Claude in Microsoft Foundry hosted on Azure. The agent performs five actions, described in this order:

1. **Choose a tool.** The agent uses tool search to pick the right tool.
2. **Search.** It searches the web.
3. **Retrieve.** It pulls in a document.
4. **Call out.** It calls an external tool through the MCP connector.
5. **Return.** It hands back a result shaped with structured outputs.

Five tools make up the webinar's subject matter: tool search, the MCP connector, web search, web fetch, and structured outputs. Beyond the build itself, the session explains how each of them works on Claude in Microsoft Foundry hosted on Azure and how viewers can confirm that theirs is set up correctly.

The build illustrates the webinar's starting point, which is that a single well-crafted prompt takes an agent only so far. Selecting a tool, searching the web, pulling in a document, reaching an external tool and shaping the final result are the ways this agent goes further through tool integrations. The presenters, Amanda Wong (Applied AI at Anthropic) and Haoran Cheng (Product Manager at Microsoft), build workflows from scratch and cover the setup choices that matter most, so that those choices are right from the start.